Six weeks ago, the developer of a gardening-advice chat silenced a 400 error on Claude Fable 5.2 by telling the API to discard mismatched reasoning. The errors stopped, the ticket was forgotten, and output usage has crept up.

That setting is `thinking.block_binding.prefix_mismatch_behavior`. It decides what happens when `system`, `tools` or earlier messages were edited and thinking blocks are sent back. The default, `"error"`, returns a 400 error. The alternative, `"drop_block"`, which requires the `thinking-binding-controls-2026-08-01` beta header, drops the affected blocks and continues without that reasoning. It is meant as a stopgap while the edits get fixed, because dropping blocks can raise output tokens.

The developer should watch the `input_transformations` entries, fix the edit behind each `prefix_binding_mismatch`, and then return to `"error"`, which suits production when a mismatch can only mean a bug. From then on, monitoring covers the 400 errors.